**Design note: who should hold a `write:claude_tag` key**

**Scope.** This note covers Enterprise Admin API keys used with the Claude Tag API, a beta for Claude Enterprise organizations only, to manage domain entries. A domain entry belongs to a Claude Tag Bundle and allows or blocks Claude's network requests to particular hosts.

**What the key can do.** A key with `write:claude_tag` can expand where Claude connects. Its holder can allow new hosts and can delete block entries, no matter who created them. Read-only entries are the exception, because the API can't update or delete those.

**Deletes deserve the same care as adds.** Removing an allow entry sounds like a tightening, but it can loosen access just as removing a block entry can. In both cases the environment, Claude's sandbox, might permit requests that the entry had been stopping. Once an entry is gone, reachability of its hosts rests on the other entries, the credentials, and that environment.

**Changes land quickly.** An edit reaches Slack threads within about a minute, and threads already under way are included. A mistaken change therefore alters what Claude can do in the middle of a task.

**Blocks have side effects too.** When any Bundle in the organization blocks a host on port 443, an attempt to add a credential for that host fails with `credential_host_restricted`. One team's block entry can thus stop another team's new integration. Credentials that already exist follow the order of precedence instead.

**Decision.** Keep the number of people holding a `write:claude_tag` key small. Jobs that only audit entries need `read:claude_tag`.